**How to add Stripe to Claude Tag**

These steps are for an admin who wants to set up the Stripe connector in Claude Tag.

1. **Create the key in Stripe.** Make a restricted key whose resource permissions are read-only. Do not use the full secret key of your Stripe account. Stripe explains key creation at docs.stripe.com/keys. Consider starting with a connection to Stripe test mode.

2. **Open the connect form.** Go to **Organization settings > Claude Tag > Claude's connectors**, click **Add**, and select **Stripe**.

3. **Fill in the two fields.**

   | Field | What goes in it |
   | :- | :- |
   | Claude's secret key | The key you created in Stripe |
   | Allowed websites | `api.stripe.com`, which is preset |

4. **Settle the reach before saving.** If this is the first credential for Stripe added from the **Claude's connectors** tab, it turns on in every workspace and every channel the moment it is saved. When you want it available in fewer places, look up where a new connector applies now, while the form is still unsaved.

5. **Save.** Click **Connect**.

6. **Check the result.** Open a new thread in a channel where the connector is on and send:

   ```text
   @Claude what can you access from this channel?
   ```

   Once the connector is live, Stripe is among the items Claude lists.